Getting a credential to a website without sending it through the language model is what the 1Password option in Claude Duet does. The agent requests the credential, approval happens in 1Password and comes from the user, and the credential travels to the browser while bypassing the model. Someone who doesn't use 1Password has a second choice when a site wants a password: entering it in the form that Anthropic provides inside the Claude app for Claude Duet sign-ins.